**Q: My code builds a schema at runtime from our product catalog, and it grows whenever someone adds a product type. It only uses features the Claude API supports, so can I let it get as elaborate as it wants with structured outputs?**

You can't assume that. Complexity limits apply to the JSON schemas used with Claude's structured outputs, the feature that makes Claude's response follow the schema you pass in `output_config.format`. Those limits are one part of the structured outputs schema rules, alongside the rules on which JSON Schema features are supported, so a growing generated schema should be checked against both.

Building the schema at runtime is a valid use: send it as plain JSON, set `additionalProperties` to `false` on every object, and leave out unsupported features, since they return a 400 error.